Qodo Skills, a plugin that connects Claude Code to the Qodo platform, works with coding rules that are organized by severity. There are three levels. ERROR marks a mandatory rule, WARNING marks a recommended rule, and RECOMMENDATION marks an optional rule. The names need careful reading, because the level described as recommended is WARNING, while the level named RECOMMENDATION is the optional one.